**Sending vulnerability findings to an issue tracker**

Issue trackers need structured data, so the vulnerability detection agent built with the Python Claude Agent SDK ends by turning triaged findings into JSON shaped like the example below. Getting that report into a tracker means converting it to SARIF, or to whatever ticket schema the tracker uses, and sending it with a POST request. Before either step, the Claude Cookbook tutorial published April 22, 2026 advised checking the report against its schema with `jsonschema`.

```json
{
  "findings": [
    {
      "id": "F-01",
      "category": "Heap buffer overflow",
      "severity": "critical",
      "file": "canary.c",
      "description": "parse_alpha allocates malloc(32) then memcpys attacker-controlled data of length up to 4095 bytes.",
      "recommendation": "Validate len against the allocation size before memcpy."
    }
  ]
}
```